Even an AI security server that handles nothing but files needs to return a verdict for a prompt. The reason shows up after a failure: once the Inference hooks circuit breaker has tripped in a Claude Enterprise organization, Anthropic tests the server with a request in prompt form. A files-only server (file checks are in beta) that gives no valid verdict leaves the breaker tripped. That prompt is the automatic recovery test request.